Anneke is designing a database table for a dashboard that shows how an agent's saved notes changed over time, and she needs to know which columns to create.

Her rows come from the Claude API's beta List Memory Versions endpoint, which returns `memory_version` objects, one for each recorded change to a memory in a memory store. Each object has thirteen fields:

- Identity: `id` (`memver_...`), `type` (`"memory_version"`), `memory_id` (`mem_...`) and `memory_store_id` (`memstore_...`).
- The change: `created_at`, `operation` (`created`, `modified` or `deleted`) and `created_by`.
- The memory as of that version: `path`, `content`, `content_sha256` and `content_size_bytes`.
- Redaction: `redacted_at` and `redacted_by`.

Several columns must allow nulls. A `deleted` version has `null` for `content`, `content_sha256` and `content_size_bytes`. A redacted version has `null` for those three and for `path`. `created_by` is `null` when the author wasn't recorded.